**Why a vault is no place to look up a lost API key**

A developer who stored a Notion API key in a Claude Managed Agents (beta) vault and later misplaced their own copy cannot recover it from the vault. A read request shows metadata and leaves the secret value out. The stored credential can still be attached to sessions through its vault, and a new value can be written over the old one. The property behind this one-way behavior is that vault secrets are write-only.